**Review notes: a personal Claude Code setup that overlaps with a project**

A developer asked for a review of the files in their home directory, alongside the repository they mostly work in:

```text
~/.claude/output-styles/review.md
~/.claude/workflows/audit.js
~/.claude/agents/researcher.md
~/.claude/commands/standup.md

.claude/output-styles/review.md
.claude/workflows/audit.js
```

**`review.md`: the project style wins.** An output style is a Markdown file of instructions that adjusts how Claude works. Styles in `~/.claude/output-styles/` are available in every project on the machine, but both files here define a style with the same name, so Claude Code uses the project's. Give yours a different name if you want it in this repository, then pick it with `/output-style`, `/config`, or the `outputStyle` settings key.

**`audit.js`: the same collision.** A workflow is a script that spawns and coordinates many subagents. Scripts in `~/.claude/workflows/` load at startup when workflows are on, and each runs as a `/<name>` command in any of your projects. A same-named workflow in `.claude/workflows/` takes precedence, so `/audit` runs the team's script in this repository.

**`researcher.md`: correct location.** Subagents in `~/.claude/agents/` use the project `.claude/agents/` format and are available across all your projects on the machine. This one gets its own context window whenever you or Claude invoke it.

**`standup.md`: works as written.** Files in `~/.claude/commands/` follow the project `.claude/commands/` format and run as `/standup` here, or when Claude matches a task to the command. A skill in `~/.claude/skills/` has the same reach and is invoked the same way, and it can bundle supporting files alongside the prompt.